Halfway through planning a week of meetings in a Claude conversation, an account manager at an office furniture supplier realizes he needs details about a few businesses and the people who work there. Switching to another tool and copying results back would break his train of thought.

Lusha's listing in the Claude marketplace addresses this situation directly. According to the listing, connecting Lusha to Claude gives access to verified B2B data, contact data and company data "without leaving your chat." B2B stands for business-to-business, so the data concerns companies and the professionals at them. Once Lusha is connected, the account manager can ask for the contact or company information in the same conversation where he is doing his planning. The listing, at claude.com/marketplace/plugins/lusha, offers an "Add to Claude" link.